A custom OpenTelemetry collector configured for Claude for M365 (the Claude add-ins for Excel, PowerPoint, Word, and Outlook) receives trace data for every user turn. Each turn arrives as a tree of spans, and the tree covers the prompt, model calls, tool executions, and context compaction. File uploads are handled separately: every uploaded file gets its own span, which sits outside the turn's tree. Custom collectors are available to Claude Enterprise organizations and direct-provider deployments.